**Nobody remembers why half our calls set `temperature`. Keep or drop during the 1.x move?**

Legacy Python codebase on `anthropic` 0.x. I'd hate to change behaviour by accident, so my instinct is to preserve every value.

**Answer:** Deleting is the default. A sampling parameter (`temperature`, `top_p`, `top_k`) earns its place only when the code visibly depends on it, such as a documented determinism requirement or an A/B test on temperature. The call must also send API version `2023-06-01` and pin a model that accepts the setting, like Claude Opus 4.6. Calls that pass those checks move the value into `extra_body`, or leave it in `params` for batch requests. A value with no visible purpose goes. If the pinned model has been retired by its platform, choose the replacement model first, because it determines whether the setting survives.